Three freelancers are about to get cluster access to work on a karaoke bar's song-request bot. The lead developer is listing which stored values could do harm if read, and she sees Secrets from both Helm and the tunnel chart.

For MCP tunnels on Claude Platform (research preview) installed with programmatic access, the sensitive data at rest is the `mcp-tunnel` Secret that the Anthropic Helm chart's setup component creates. It holds the tunnel token and TLS private keys, so its namespace should get her team's standard Kubernetes Secret protections.

Helm's release-history Secrets also keep these values:

```yaml
api:
  wif:
    federationRuleId: "fdrl_..."
    organizationId: "00000000-0000-0000-0000-000000000000"
```

Everything under `api.wif.*` is an identifier and not a secret, so finding it in release history is not a risk.